**Calling a plugin skill and reading its text in Python**

*Using the Python Claude Agent SDK. I want to run my plugin's `greet` skill and print only Claude's text. What does that loop look like?*

Pass the plugin through `ClaudeAgentOptions`, use `/my-plugin:greet` as the prompt, and iterate with `async for`:

```python
import asyncio
from claude_agent_sdk import query, ClaudeAgentOptions, AssistantMessage, TextBlock


async def main():
    async for message in query(
        prompt="/my-plugin:greet",
        options=ClaudeAgentOptions(
            plugins=[{"type": "local", "path": "./my-plugin"}]
        ),
    ):
        if isinstance(message, AssistantMessage):
            for block in message.content:
                if isinstance(block, TextBlock):
                    print(f"Claude: {block.text}")


asyncio.run(main())
```

Two type checks do the filtering. `isinstance(message, AssistantMessage)` picks out Claude's replies, and within each reply `message.content` holds blocks, of which the `TextBlock` instances carry the words in `block.text`. All four names are imported from `claude_agent_sdk`.